**Per-speaker audio in a Zoom bot: possible?**

Yes. Besides the callback for mixed audio, the Zoom Meeting SDK's audio delegate has `onOneWayAudioRawDataReceived(AudioRawData* data, uint32_t node_id)`, which hands you the audio of an individual participant. The meeting-bots guide in the partner-built Zoom plugin for Claude describes this stream as useful for speaker identification, meaning working out who is talking. Its example passes both arguments to a speaker identifier:

```cpp
void onOneWayAudioRawDataReceived(AudioRawData* data, uint32_t node_id) override {
    speakerIdentifier.process(node_id, data);
}
```

The override sits in the same `IZoomSDKAudioRawDataDelegate` subclass that receives the mixed stream, so one delegate can handle both kinds of audio.